`speed: "fast"` requests fast mode. On Claude Opus 5.6 it returns an error if fast mode isn't available for that request, so code coming from Claude Opus 5.5, Claude Opus 5, or Claude Opus 4.6 should have availability checked before the switch. Claude Opus 5.6 has fast mode on Claude Models on Google Cloud (Anthropic managed) and on Claude Models on Google Cloud (Google managed).